To see 100 sample rows from a payer's SQL claims database, Claude attaches it in DuckDB, which has native scanners for most of the common systems:

```
duckdb -c "ATTACH '<conn>' AS src; DESCRIBE; SELECT * FROM src.<t> LIMIT 100"
```

The access it requests beforehand is a read-only connection string, with `psql` or `sqlcmd` credentials as the alternative. This is the route for Postgres, Snowflake, SQL Server, BigQuery and Oracle in LOAD-CLAIMS, the onboarding guide of the fraud-detection skill in anthropics/healthcare.